Even a fully scripted bucket attachment ends with a look at the Claude Console. In Enterprise Frontier Safeguards (EFS, in beta), Anthropic Human Review can need up to 2 hours to turn off after your Admin API request, and the confirmation appears in the workspace's side panel on the Workspaces page. Review is off when **My organization** is shown for the field **Case review by**. If it isn't shown, talk to your Anthropic account team before the workspace gets real traffic.